**Does Proxy Mail QA work for a Flutter app?**

Yes. The `mobile-sign-up-testing` skill in the Proxy Mail QA plugin from the Claude marketplace supports Flutter apps, along with iOS, Android, React Native and Expo apps. It tests sign-up, email verification codes, magic links and password resets, using disposable Proxy Mail QA inboxes to receive the emails. One of the ways the skill runs these tests is by driving the iOS Simulator.